# A Service Account's Timeline as Seen Through `anthropic_service_accounts`

The `anthropic_service_accounts` data source belongs to the Anthropic Terraform provider, which is in public beta. Each entry in its `items` list has ten read-only String attributes. Four of them, `id`, `name`, `description` and `organization_role`, say what the account is. The other six, `created_at`, `created_by_actor_id`, `updated_at`, `updated_by_actor_id`, `archived_at` and `archived_by_actor_id`, record its history in three stages. Each stage also names an actor, meaning whoever performed the action, by a tagged ID that begins with `user_` or `svac_`.

**Stage 1: creation.** The time the service account was created appears in `created_at`. The actor that created it appears in `created_by_actor_id`.

**Stage 2: the latest update.** The `updated_at` attribute gives the time of the last update, and `updated_by_actor_id` gives the tagged ID of the actor that made it. Both refer to the most recent update only.

**Stage 3: archiving.** If `archived_at` is set, the service account is archived. The actor that archived it is recorded in `archived_by_actor_id`.

Seeing the third stage takes one extra argument. The optional Boolean `include_archived` is false by default, so archived resources are not included unless a configuration asks for them:

```hcl
data "anthropic_service_accounts" "history" {
  include_archived = true
}
```

With that setting, archived service accounts are included in `items`, and the `archived_at` value on each entry tells the archived accounts apart from the rest.